Photography studios using a gallery-captioning service receive an email link for putting their Claude usage on their own bill. The developer prepares each link ahead of time, and studios that click late or twice land on an error page with no redirect back.

The link depends on a pushed authorization request (PAR, RFC 9126), which Claude Platform OAuth requires for Linked billing. In a PAR, the back end sends the authorization parameters to `https://auth.claude.com/v1/oauth/par` and receives a `request_uri`, which it then uses in the browser redirect to the approval page at `https://auth.claude.com/oauth/authorize`.

If that `request_uri` has expired or was already used, `auth.claude.com` shows an error page and doesn't redirect the browser. The remedy is a new pushed authorization request, so the email should point to the service's own page, which sends a fresh PAR on each click. Claude Platform OAuth is in beta and can change.